The decision-first reply layout in the Claude for Manufacturing `custom-connector` skill, which leads with a recommendation and moves ladder research to a plan file, applies only to a plan or "how do we connect" request. A request to set up, build, map files, test a connection, or register or verify one is answered in full in the reply, as is a question about one system. When the person asked for the field mapping onto the dataset's own column names, its transforms or the test results, these always appear in the reply. Tier 1 or 2 setup steps also stay there, because the admin acts on them.